The same few hands go up every time Mr. Okafor asks his fifth graders about a reading, and the new words he teaches rarely show up in their writing. In its typical ELA arc for grades 3–5, Anthropic's `k12-lesson-plan-creation` skill has a Discussion phase and a Vocabulary phase that bear on both problems.

Discussion uses Think-Write-Pair-Share, so all students write before speaking. The questions follow a set progression: general understanding → key details → vocabulary/structure → author's craft. Vocabulary then covers 2 Tier 2 words, the skill's label for the lesson's target vocabulary, taught with their context in the text. Those words carry forward, because students use them in the writing task that comes next. In Mr. Okafor's room, every student would have something on paper before anyone is called on.